**Which command fits which PostHog task in Claude Code**

For debugging, the command is `/posthog:errors`. For A/B testing it is `/posthog:experiments`. Analytics queries have `/posthog:insights`, and managing feature flags has `/posthog:flags`. Each of these is a slash command, entered in Claude Code with the `/posthog:` prefix, and together they make up four of the 12 slash commands that come with the PostHog plugin for Claude Code.